**Published custom skills in the Claude Science desktop app**

Custom skills that a member publishes from the Claude Science desktop app are among the items the app sends to Anthropic. They travel over TLS, signed in with the member's Claude account, and are stored with that member's claude.ai skills. This concerns the standalone app, to which access ended on December 16, 2026 (January 8, 2027 for Enterprise).